# Project memory in Claude Code: `/init`, `/memory` and `/clear`

Claude Code keeps a project's durable context in `CLAUDE.md`, a plain markdown file that Claude reads automatically at the start of every session in that directory. The file holds things such as build commands, conventions and hard constraints. Three slash commands are the everyday tools for working with this memory.

`/init` creates the starting point. Run in a project, it has Claude explore the codebase and draft a `CLAUDE.md` that covers build and test commands, a structure overview and the conventions it detects. The draft needs a review to remove anything inaccurate before it is committed.

`/memory` makes the memory visible. It shows what memory Claude is using, which matters because Claude merges several files: a personal one at `~/.claude/CLAUDE.md`, the main one at the repository root, and subdirectory files that load on demand when Claude reads files in those directories.

The same command is one of two ways to add a rule without leaving the session. A developer can open `/memory` and edit the file directly, or can ask Claude to "remember" the rule, in which case Claude appends it to the right `CLAUDE.md`:

```text
Remember: do not edit generated/.
```

`/clear` acts on the conversation and leaves the memory in place. It starts fresh while project memory is kept, since the lasting context lives in `CLAUDE.md` and the chat history is not needed to carry it forward. A rule like the one above therefore outlasts a `/clear` once it has been written to the file.